Page Up, Page Down and End control movement through the transcript in the terminal view of `ant beta:sessions connect`, the `ant` CLI command (1.32.0 or later) that attaches to a Claude Managed Agents session. Page Up and Page Down scroll. Once you scroll up, the view pauses its live following of the session. End resumes following, so press it when you have finished reading earlier messages or tool calls.